The Zoom Video SDK UI Toolkit, a set of pre-built video chat components, is available on three platforms according to the partner-built Zoom plugin for Claude. Web uses the package `@zoom/videosdk-zoom-ui-toolkit`. iOS is covered by the repository zoom/videosdk-zoom-ui-toolkit-ios, and Android by zoom/videosdk-uitoolkit-android-sample. React Native and Flutter have no toolkit, so developers on those two platforms use the SDK with a custom UI.